**Choosing between message threads and managing history myself. Do I lose any summarization options with threads?**

You lose one. On-demand compaction, the beta feature (header `compact-2026-09-04`) where your application sends the `compaction` parameter and Claude returns a summary block, is not available with message threads.

Threads aren't left without compaction entirely. One form of threshold compaction, which is compaction at a token threshold, is accepted on a thread on three platforms: the Claude API, Claude Platform on AWS, and Claude in Microsoft Foundry. If your design depends on the application picking the exact moment to summarize, such as at the end of a task, threads won't give you that and you'd keep the history in `messages` yourself.